**Q: I've got 1,000 Claude request timings sorted fastest to slowest. Which ones am I supposed to look at?**

That depends on which requests you care about. The typical request, p50, is the middle one: half are faster and half are slower. The slow requests, p90, are the slowest 1 in 10, so the last 100 rows of your list. The slowest, p99, are the slowest 1 in 100, your last 10 rows, and p99 needs many tasks to measure reliably.

When nothing points elsewhere, the default is the median (p50) with no target. Depart from that default when slow outliers, a deadline or a specific target is the actual concern.